Adding the Claude sign-in button is how an application offers signing in with Claude through Claude Platform OAuth, a beta that might not be suitable for production use. The button sits next to the application's other sign-in options. Its `href` holds the back-end route that starts the sign-in, and Anthropic's sample fills it with `/auth/claude` (logo omitted below):

```html
<a class="claude-button" href="/auth/claude">
  <!-- inline SVG of the Claude logo -->
  Sign in with Claude
</a>
```